**Code review pushback: "We already downscale before calling Claude, so a server-side resize can never happen." True?**

Only while your pipeline keeps producing the right sizes. Two ordinary changes can bring server-side resizing back without any warning: adding a new image source, or moving to a model on a different resolution tier (standard versus high-resolution, each with its own size limits). Once Claude resizes, the coordinates it returns refer to the resized image rather than the one you sent.

To surface that drift, mark the image block in the Messages request with `"transformations": { "oversized_image": "error" }`. A marked image that would be resized then causes a 400 `invalid_request_error` rather than a quiet downsize.